Editing a system prompt does not have to discard cached tool schemas on the Claude API. With prompt caching breakpoints on both components and the tools left unchanged, the next response shows a cache write for the new system prompt and a read for the tools, called a partial cache read. Only the changed content is processed again. This depends on the tools being long enough by themselves to meet the minimum length for caching.